**No Kubernetes here, just one VM with `docker-compose.yml`. What do I edit so self-hosted Claude Managed Agents has enough CPU and RAM for big workflow runs?**

On Docker Compose, you size the host. The machine that runs the server has to supply the CPU and memory for dynamic workflows, the beta feature in which an agent writes a script that starts many agents. The values-file route belongs to Kubernetes, where you set `requests.cpu` and `limits.memory` under `server.resources` in the server values file.

The target is the same on both platforms. If your runs often come close to 128 workflow agents at once (the per-server maximum with the default `scheduler.max_concurrent_turns`), give each server 4 vCPUs and 8 GiB of memory, plus 1 GiB if you use the Files API.